The monthly bill surprised a real-estate listing company. Claude writes quick photo captions and careful neighborhood comparisons in the same agent chat, and the developer has been typing "don't overthink this" into prompts to hold spending down.

The Claude API offers the effort parameter for this trade. It has levels, and the choice of level balances cost against quality. Effort also interacts with thinking, so a change to one should be reviewed alongside the other.

Because captions and comparisons share a conversation, the level may need to move partway through. There are two ways to change effort mid-conversation. The levels, the tradeoffs, the interaction with thinking and both ways are laid out at `https://platform.claude.com/docs/en/build-with-claude/effort.md`. Per-message effort, requested with a system message and a beta header, has a separate page at `https://platform.claude.com/docs/en/build-with-claude/effort-per-message.md`.